To initialize the Zoom Video SDK in a Flutter app, the code creates an SDK object and then awaits an initialization call that carries a configuration with the domain `'zoom.us'` and logging enabled. The Zoom plugin's Flutter setup guide, in Anthropic's knowledge-work-plugins repository, shows this as the step after installing the package. The configuration type is `InitConfig`, the call is `initSdk`, and the object is a `ZoomVideoSdk` instance:

```dart
final zoom = ZoomVideoSdk();
await zoom.initSdk(InitConfig(domain: 'zoom.us', enableLog: true));
```